**Reassigning a device that ran Claude for M365**

Credentials can remain on a Windows or macOS device that is passed to someone else, because the storage of the Claude for M365 add-in persists until the device is wiped or the previous user's operating system profile is removed. Other copies need attention as well. After verifying that every copied folder exists off the device, delete the on-device output folder, if there is one, and any folders moved out by a swap undo (the reversal of a store restore on Windows). The export itself counts as a secret, stored away from the device and the user's profile.